Before a quarterly review, a plant director asks which numbers should be credited to the workflow that runs from inspection finding to corrective action.

The `inspection-to-capa` skill in Anthropic's Claude for Manufacturing plugin names two metrics for its chain: CAPA closure time and first-pass yield. CAPA refers to the corrective action that follows a nonconformance. Both metrics are owned by `root-cause-capa`, one of the chain's two member skills.

The other member, `ncr-writeup`, also moves two measures inside the chain: nonconformance closure time and escape response time. The chain does not claim those, because it is named for the corrective-action loop. If the director follows the skill's own accounting, the chain is listed against CAPA closure time and first-pass yield only.